Turning sandbox mode on or off in Claude Code takes a single command typed during a session. It acts as a toggle, switching the mode's state when you run it, and its name is `/sandbox`. Keep in mind that it isn't offered everywhere Claude Code runs, because it is restricted to the platforms that support it.